Dr. Amara Okafor runs a university lab and remembers that her students talked about replacing the freezer. She cannot recall which chat room the conversation happened in, and it may have come up in more than one.

Because she knows the subject but not the location, the right tool in the Slack plugin for Claude Code is `/slack:find-discussions <topic>`. This slash command takes a topic as its argument and finds discussions about that specific topic across Slack channels, so she does not have to name any channel. She would enter:

```
/slack:find-discussions freezer replacement
```

That differs from the plugin's `/slack:summarize-channel <channel-name>` command, which starts from a known channel and summarizes its recent activity. The plugin is kept under `partner-built/slack` in Anthropic's knowledge-work-plugins GitHub repository.